**Serverless receiver here, and cold starts sometimes push our reply past six seconds. Does a late 200 count for Anthropic's organization webhooks?**

A late reply counts as a failure. An attempt succeeds only when your endpoint returns a `2xx` status within 5 seconds; any other response, or none, is a failed attempt.

Anthropic then retries a few times over the next few minutes. If none of those attempts succeeds, it drops the event without telling you, so even a short stretch of slow or missing responses can lose events. Deliveries that keep failing also lead Anthropic to disable the endpoint.

Send the `2xx` quickly and do slow work after responding. Because this Claude API beta feature can drop events, also check the resources behind your events at a regular interval, such as once a day.